An event-ticketing company wants to plug Claude into an off-the-shelf workflow automation tool that drafts replies to refund requests. The tool's settings screen has a single field for a bearer token and no way to sign requests with AWS credentials. The developer's first idea is to create a permanent key in the AWS Console and paste it in.

Claude Platform on AWS, the Anthropic-operated Claude platform reached through an AWS account, offers another route: a short-term API key generated from the company's AWS credentials. It takes the place of a long-lived Console key when a credential has to be handed to a separate process. Typical recipients are an LLM gateway, a serverless function, or a tool like this one, which supports bearer-token authentication but not SigV4 (AWS Signature Version 4 request signing). The token travels as `Authorization: Bearer <token>` and lasts at most 12 hours.